`ReadBucketConfiguration`, a statement in the maintenance role's policy in Anthropic's Enterprise Frontier Safeguards (EFS) CloudFormation template, gives Anthropic read access to the settings of a customer-held S3 bucket. Every action in it is a `Get`, so none of these settings can be changed through it:

```yaml
Action: ["s3:GetBucketLocation", "s3:GetBucketVersioning", "s3:GetLifecycleConfiguration", "s3:GetEncryptionConfiguration", "s3:GetBucketPublicAccessBlock", "s3:GetBucketOwnershipControls", "s3:GetBucketObjectLockConfiguration", "s3:GetBucketRequestPayment", "s3:GetReplicationConfiguration", "s3:GetMetricsConfiguration", "s3:GetInventoryConfiguration", "s3:GetBucketPolicy"]
```

The resource is the ARN of the bucket itself.